**Leaving an MCP widget for an external page**

Neither `window.open()` nor `<a target="_blank">` works inside an MCP app widget, since the sandboxed iframe that holds it blocks them. Every outbound link must instead go through the host, which opens it in a new browser tab. For an anchor in rendered HTML, the widget catches the click, calls `e.preventDefault()`, and hands over `e.currentTarget.href`. The messaging reference in Anthropic's `build-mcp-app` skill (`mcp-server-dev` plugin) requires the `@modelcontextprotocol/ext-apps` method `app.openLink` for this.

```js
card.querySelector("a").addEventListener("click", (e) => {
  e.preventDefault();
  app.openLink({ url: e.currentTarget.href });
});
```